**Glossary: authentication terms for Claude Models on Google Cloud (Anthropic managed)**

**Access token.** The credential on every request. It is a Google OAuth 2.0 token, sent as `Authorization: Bearer`, and its scope is `https://www.googleapis.com/auth/cloud-platform`.

**API key.** Not used by this offering. The Anthropic organization created during setup can't be issued API keys in the Claude Console.

**Gateway.** Google Cloud's entry point at `claude.googleapis.com`. It does three things in sequence for each request: it checks the Google Cloud credentials, it checks that the caller holds the required IAM permission, and it forwards the request to Anthropic. Validation of the request itself happens at Anthropic, after the forward.

**Application Default Credentials (ADC).** The Google mechanism from which the SDK client obtains a token when you hand it nothing else. Any credential source that ADC supports works.

**Attached service account.** The service account attached to a workload running on Google Cloud, such as one on Compute Engine, GKE or Cloud Run. Through ADC, the SDK client uses it automatically.

**Workload Identity Federation and service account impersonation.** Two more sources that work through ADC. Their configuration is the same as for any other Google Cloud API.

**Token provider.** A function or token source, passed when the client is created, that returns an access token.

**Credentials object.** A Google credentials object, also passed when the client is created. The Go SDK has no such option.

**Credential precedence.** The order in which the SDK client looks for a credential: token provider, then credentials object, then ADC. The search ends at the first one found.